**Security review next week. If we host the sandboxes for Claude Managed Agents ourselves, can I tell the reviewers that Anthropic is out of the security picture?**

No, the duties are divided. Whatever kind of environment you use, Anthropic keeps securing the pieces it operates: the integrity of sessions and the work queue, isolation between tenants, and agent-context minimization. Self-hosting (currently in beta) adds a second list that belongs to you. You harden the sandbox image and runtime, restrict network egress, store and rotate credentials such as the environment service key, limit what tool processes can touch, and manage any session content or memory store copies that end up on your machines. Give your reviewers both lists, with an owner named for each item on yours.